**Where Claude Sonnet 5.6 thinking blocks carry over**

Thinking blocks produced by Claude Sonnet 5.6, which hold the model's reasoning in a conversation, carry over to just one other model: Claude Opus 5.6. When a request goes to any other model, the Claude API drops them from that request. Blocks from Claude Sonnet 5.5 are more portable and carry over to several other models. After a model switch, continue sending the complete conversation history, because that lets Claude Sonnet 5.6 read its own blocks if the conversation returns to it.